`created_at` is the time field that the Security posture burst rule counts by. This SIEM (security information and event management) rule alerts when one person makes many attestation changes, and `created_at` measures the person's pace, not your ingestion's. Count over every Compliance API Activity Feed activity you stored, but alert only for a group that holds an activity stored since the rule's last run. A late activity then joins a burst whose other activities you stored earlier.